**Old bookmarks, new questions**

Nadia returns to Model Context Protocol (MCP) SDK work after months away. Her Discord bookmarks for client registration, mix-up attacks, extensions and tutorials all lead to channels where she can read but not write.

All four were archived read-only when the MCP Authorization Interest Group consolidated discussion into `#auth-ig`:

- `#auth-wg-client-registration` (completed) covered Dynamic Client Registration, Client ID Metadata Documents, software statements and pre-registration.
- `#auth-wg-mixup-protection` (completed) covered authorization-server mix-up and token-audience confusion mitigations.
- `#auth-wg-profiles` (completed) covered the Client Credentials, Enterprise-Managed Authorization, DPoP and Workload Identity Federation extensions.
- `#auth-wg-improve-devx` (dormant) covered best-practices guidance and tutorials beyond the normative spec.

The profiles work carries on in the DPoP and Workload Identity Federation threads of `#auth-ig`. The other three topics continue as `#auth-ig` threads as needed, so Nadia can start one for her question.